**A document from turn one, needed on turn twenty**

Consider a long analysis session on the Claude Messages API where the first message brings in a file and later requests send only follow-up questions. That file has to remain available throughout the conversation, and the same goes for any file added along the way. The reason lies in how message threads (beta, `thread` field, header `message-threads-2026-08-12`) keep their server-side conversation: files are held by reference.